**Porting constructor arguments from Python to other languages**

This Python line fixes the project and workspace in code, so environment variables can't change them:

```python
from anthropic import AnthropicGoogleCloud

client = AnthropicGoogleCloud(project="search-demo", workspace_id="wrkspc_...")
```

Translating it to another beta client for Claude Models on Google Cloud (Anthropic managed) means adjusting names. Ruby keeps both. TypeScript and PHP keep `project` and switch to `workspaceId`. Go uses `Project` with `WorkspaceID`, and C# sets `Project` with `WorkspaceId` on `GoogleCloudClientOptions`.